Noor is building a reminder tool for a nonprofit whose coordinators want messages in Zoom chat to go out under their own names. She needs the sign-in sequence in order.

The Zoom Plugin's API Selection Guide shows three steps for the Zoom Team Chat API, which uses User OAuth. The app redirects the user to the consent page, exchanges the returned auth code for an access token, and sends that token in an `Authorization: Bearer` header:

```javascript
// Step 1: Redirect user to OAuth consent page
const authUrl = `https://zoom.us/oauth/authorize?response_type=code&client_id=${CLIENT_ID}&redirect_uri=${REDIRECT_URI}`;

// Step 2: Exchange auth code for access token
const tokens = await exchangeCodeForToken(code);

// Step 3: Use access token to send messages
fetch('https://api.zoom.us/v2/chat/users/me/messages', {
  headers: { 'Authorization': `Bearer ${tokens.access_token}` }
});
```

Each coordinator logs in and consents, and the resulting token covers that coordinator's data only.